Matter type is one of the intake questions in the `matter-workspace` skill of the litigation-legal plugin, found in Anthropic's claude-for-legal repository. The skill tells Claude to read the plugin's practice profile for typical categories, and for litigation-legal it lists these: contract dispute, employment, IP, regulatory / investigation, product liability, class action and other. The question comes up during the interview that runs when a new matter workspace is created with `/litigation-legal:matter-workspace new <slug>`.